A logistics agent on Claude Managed Agents calls two carrier services. One expects its key in a request header, and the other wants the key inside the request body. Both keys are stored in a vault as environment variable credentials, and the developer needs each value to end up in the right part of the outgoing call.

The `injection_location` setting on environment variable credentials handles this. A credential's value is substituted at egress, meaning as the agent's request goes out, and `injection_location` controls where that substitution occurs. There are three possibilities: the outbound request headers, the request body, or both.

For this agent, the first carrier's credential is set to substitute into headers and the second carrier's into the body. A service that needs its key in the two places at once is covered by choosing both. Vaults gained the setting on June 30, 2026.